**Briefing: Diffit in the Claude marketplace**

Diffit is one of the listings in the plugins section of the Claude marketplace on claude.com. Its page is at https://claude.com/marketplace/plugins/diffit, and the line under its name reads "Quality, classroom-ready resources for anything."

*What the listing says Diffit offers.* The description promises two kinds of help. One is supplemental resources for the classroom, which the listing describes as "quality." The other is differentiation support. Both are offered for any topic, skill or standard, so by the listing's account a request can start from a subject to cover, a skill to practice or a standard to address. These statements are the listing's own description of the product.

*Which tools it names.* Under the heading "Tools," the Diffit page gives two names:

- `create_resource`
- `get_resource_status`

Both names contain the word "resource," the same term that the tagline and the description use for what Diffit produces. The page lists the two tools by name only.

*How to add it.* The listing carries an "Add to Claude" link, which opens in a new tab.